**Q: OK, the Compliance API is switched on for our Claude Enterprise org. Are we done?**

Not yet, because someone has to read it. A record that no one reviews isn't actually a control, so the decision that matters after enabling the Compliance API is who looks at the conversation content and audit log events it carries.

Many companies already have a place where security logs go, either a SIEM (security information and event management tool) or the central collection point of their security tooling, with an owner who reviews what arrives. Route the Compliance API there. Claude then becomes one more source in a review process that already exists.